A game studio uses several cooperating agents to draft quests: one plans, and others write dialogue and item descriptions. To debug handoffs, a developer has been prompting each agent to print a line saying whom it just contacted.

Multiagent sessions in Claude Managed Agents record these handoffs as events, so the printed lines are unnecessary. A cross-thread message shows up as `agent.thread_message_sent`, which carries `to_session_thread_id`, or as `agent.thread_message_received`, which carries `from_session_thread_id`. The first field names the destination thread, and the second names the thread that the message came from.

A debugging view can draw its arrows from those ids. New subagent threads are announced by `session.thread_created`, and each session thread has its own stream at `GET /v1/sessions/{sid}/threads/{tid}/stream`.